The `organization_id` query parameter of the Claude API's Get Plugin Version endpoint (Plugins API, Claude Enterprise only) lets a `read:org_audit` or `read:compliance_org_data` key created for all of a parent's linked organizations choose a child organization to read. Bad values fail in two ways. A value that is neither a UUID nor an `org_`-prefixed ID returns a 400. An organization that is not a child of the key's parent returns a 404, as does an organization where the Plugins API is not available.